A Windows administrator at a logistics company keeps the app's settings in each user's registry policy. He adds one machine-wide setting to limit downloads from remote servers, and on his test PC all the per-user settings stop applying.

The setting is Claude Desktop's `remoteFileDownloads` key, which governs downloads from SSH hosts and WSL Code sessions. While Windows machine policy (`HKLM`) holds this key, Claude Desktop applies nothing from a per-user policy (`HKCU`). The order for the rollout is:

1. Update all devices to Claude Desktop 5.1231.0 or later.
2. Move everything in the `HKCU` policy into the `HKLM` policy.
3. Set `remoteFileDownloads`, in the same policy that holds any inference provider or bootstrap keys.

A policy also changes how WSL sessions and shell commands in Code sessions work on the device.